Offering an MCP connector that users opt into is different from withholding it. In Claude Desktop on 3P, withholding means removing the connector from `managedMcpServers` or blocking its tools through `toolPolicy`. Opt-in means the connector begins switched off for each person, and anyone can still switch it on. That second behavior comes from setting `defaultState` to `off` on the entry. The only other value is `on`, which is also what applies when the field is absent.